After a first wave of parallel agents reports, two questions remain: are these findings right, and what did nobody find? Anthropic's orchestration mode example for the Claude API (Python SDK, `claude-opus-5-6`) answers each with a pattern in the description of its custom `Workflow` tool. For correctness, a second wave of agents tests the earlier findings against the material they came from, which is called adversarial verification. For omissions, a single agent searches for whatever the others missed, and that agent is the completeness critic.